Short planning advice is what the team behind an aquarium-stocking assistant wants, but a hard limit worries them. They picture the smarter model writing a leisurely preamble about water chemistry, unaware of any ceiling, and getting cut off before it names a single fish.

On the Claude API advisor tool (beta), the advisor, meaning the stronger model that the executor model consults, is told about its budget. With `max_tokens` on the tool definition, the server emits a remaining-tokens budget block in the advisor's prompt so that the advisor self-shapes its output toward the cap.

```json
{
  "type": "advisor_20260301",
  "name": "advisor",
  "model": "claude-opus-5-5",
  "max_tokens": 1200
}
```

The cap covers thinking plus text per call. It can still be reached, in which case the result block carries `stop_reason: "max_tokens"` and the executor sees a truncation note appended to the advice.